**What changes at the HTTP layer in the `anthropic` Python SDK 1.x**

Version 1.x of the `anthropic` Python SDK, the client library for the Claude API, replaced `httpx` with `httpx2`, a maintained, API-compatible fork. Several upgrade tasks for a 0.x project follow from that swap.

The first concerns your own imports. A module containing `import httpx` or `from httpx` is a candidate for change when it hands `httpx` objects to the SDK. A module that uses `httpx` to talk to some other service is unrelated to the upgrade and stays as written.

The second concerns tools that work by patching `httpx`. Since SDK requests now travel through `httpx2`, those patches no longer sit on the path, and the loss is silent. HTTP mocking is one affected group: `respx`, `pytest_httpx` with its `httpx_mock`, `vcr` and `MockTransport`. Tracing and application performance monitoring (APM) form the other: OpenTelemetry's `HTTPXClientInstrumentor`, found in `opentelemetry.instrumentation.httpx`, and Sentry's `HttpxIntegration`. After the upgrade, both groups stop seeing the traffic that the SDK sends.

The third concerns dependency pins. Besides the `anthropic` entries in manifests and lockfiles, look for `httpx-aiohttp`, which may also be spelled `httpx_aiohttp`. The aiohttp transport ships inside SDK 1.x, so a pin that exists only to make `DefaultAioHttpClient()` work can be removed.

These searches locate the candidates:

```bash
rg -n -F -e "import httpx" -e "from httpx" .
rg -n -F -e respx -e pytest_httpx -e httpx_mock -e vcr -e MockTransport .
rg -n -F -e HTTPXClientInstrumentor -e HttpxIntegration .
rg -n -F -e httpx-aiohttp -e httpx_aiohttp .
```